**Identifying which thread to stream on Amazon Bedrock**

To stream a thread's events with Claude Managed Agents (beta) on Amazon Bedrock, a client supplies two string identifiers in the URL: one for the owning session and one for the thread itself. The session's unique identifier goes in the `session_id` path parameter, and the thread's ID goes in `thread_id`. With shell variables, the Stream Session Thread Events URL looks like this:

```
https://bedrock.$AWS_REGION.amazonaws.com/anthropic/v1/sessions/$SESSION_ID/threads/$THREAD_ID/stream
```